**`CLAUDE.local.md` in Claude Code**

`CLAUDE.local.md` is the file for your personal preferences in Claude Code. It is used in place of `CLAUDE.md` for that kind of content, leaving `CLAUDE.md` for project information such as test commands, conventions and team decisions. To keep it out of the repository, you add it to `.gitignore` yourself:

```text
CLAUDE.local.md
```